**Connector names are hashed in the telemetry, so nobody can tell which connectors we run. Right?**

Hashing gives less protection than that. In Claude Desktop on third-party (3P), Claude Code's usage telemetry sends a hash of each connector's name, each connector's address, and each tool's name. Someone who guesses a name or an address can match the guess to its hash.

Names can also go out unhashed in two cases: when Anthropic lists the connector publicly, and when a user runs a slash command that the connector provides. Version matters too, since the hashes for connector and tool names in the Claude tab require Claude Desktop 18.19841.1 or later. This data is part of non-essential telemetry, controlled by `disableNonessentialTelemetry`.